# Troubleshooting: finding the right console on Claude Platform on AWS

Claude Platform on AWS, the Anthropic-operated Claude API accessed through an AWS account, divides administration between the AWS Console and the Claude Console at `platform.claude.com`. These entries cover tasks that developers may attempt in the wrong place.

**"I have never been given a Claude Console user for this organization."**
Access is federated through AWS IAM, and the platform provisions your Claude Console user just-in-time when you first sign in. Assume an IAM role that holds `aws-external-anthropic:AssumeConsole`, open the **Claude Platform on AWS** service page in the AWS Console, pick **Admin** or **Developer**, and click **Sign in**. The AWS Console issues a JWT and sends you to `platform.claude.com`.

**"I can't tell which organization the Claude Console is showing."**
Look at the bottom-left of the sidebar. After a sign-in through the AWS Console, the Claude Console is scoped to your Claude Platform on AWS organization and displays **Account managed by AWS** there.

**"I'm looking in the Claude Console for a way to generate an API key."**
Keys for this platform are generated in the AWS Console, where the service page sidebar has an **API keys** entry. Requests can also authenticate with AWS credentials.

**"I want to add a teammate to the organization."**
Membership is managed in AWS IAM and not in the Claude Console.

**"I don't know my workspace ID."**
Open **Workspaces** on the AWS Console service page, or check the Claude Console. The value starts with `wrkspc_` and continues with an alphanumeric identifier. If you have just completed organization setup, the AWS Console prompts you to create the workspace.